**A developer asks:** All our services have SPIFFE identities. Will the Claude API accept them as is, or are there catches?

**Answer:** They can authenticate through Workload Identity Federation (WIF), under two conditions. First, the credential must be a JWT-SVID, meaning the SPIFFE identity issued as a signed JSON Web Token. WIF does not accept X.509-SVIDs, so a deployment that only hands out those has to make JWT-SVIDs available to its workloads first. Second, the JWT-SVIDs must be OIDC-compatible. The issuer can be SPIRE or any other SPIFFE-conformant implementation. Whichever you use, check that its tokens carry `iss` and `iat`, because Anthropic requires both claims and the JWT-SVID spec mandates neither.